A contact-center engineer has had an AI assistant draft a new skill for her team's Zoom setup, and the draft reads cleanly. Before she opens a pull request, she wants to know which parts she has to check herself. The CONTRIBUTING.md of the partner-built Zoom plugin, kept in the GitHub repository anthropics/knowledge-work-plugins, names four areas of AI-assisted skill contributions that require human review: technical accuracy, real-world gotchas, business logic and security practices. A skill here is a folder whose entrypoint is a `SKILL.md` file. The same guide allows Claude or other AI assistants to help with research, drafting, code examples, cross-referencing and formatting, but it assigns those four areas to a person. She reads the draft once for each of them before submitting it.